# Worked example: replacing an MCP tunnel while moving to Kubernetes

A team uses MCP tunnels on Claude Platform (research preview) so that Claude Managed Agents sessions can reach an internal wiki's MCP server. Its tunnel stack, the software inside the network that dials in with the tunnel token, runs on one host under Docker Compose. The team is moving to a Kubernetes cluster and chooses to create a new tunnel there and retire the old one.

The order of work follows from how archiving behaves. A tunnel refuses connections from the moment it is archived, so the old tunnel is archived last.

1. An admin creates a tunnel named `wiki-k8s` on the MCP tunnels page, with the intended workspace selected.
2. The team installs the tunnel stack on the cluster using Anthropic's Helm chart. Helm deployment supports both the programmatic-access flow and the manual flow. The team picks manual, so it copies the token, registers a CA certificate, and supplies the token and its server certificate to the stack as secrets.
3. In the **Create session** dialog box, an engineer creates a new agent, selects `wiki-k8s`, and enters `wiki` as the subdomain and `mcp` as the path.
4. The engineer asks the agent to use a wiki tool and sees a tool call followed by its result.
5. With the replacement working, the admin returns to `platform.claude.com/workspaces/default/resources/mcp-tunnels`, selects the old tunnel's workspace in the sidebar picker, opens that tunnel's row menu, and chooses **Archive**.

To confirm the outcome, the admin sets the list filter to **Archived** and finds the old tunnel there. The **All** filter would show it too.